Visitors keep asking a museum guide app questions while their long tour chat is being condensed behind the scenes. Three exchanges arrive before the summary is ready. The developer, using `claude-haiku-5-5`, wonders what status those exchanges have.

In compaction on the Claude API (beta, `compact-2026-09-04`) they are kept turns: the turns that follow the compaction block. A turn becomes kept either by arriving while the API writes the summary in the background, as here, or by being a recent turn deliberately left out of the compaction request.

Whether the thinking inside them stays valid matters only when two things are true. The app sends thinking blocks back to a model with preserved thinking (one that checks earlier thinking against its conversation, such as `claude-haiku-5-5`), and it keeps turns after the block, or after its own summary or cut. A guide that never returns thinking blocks can ignore these rules.